Creating, running, and sharing desktop apps from work made in Claude became possible on November 24, 2026, when Anthropic began a beta rollout in Claude for Mac and Windows. The starting material is an artifact, something Claude produces like a chart, a webpage or a tracker, which is then turned into a Mac or Windows app. Anthropic named this capability "Install as app."